**`mcp_server_url` and `mcp_servers[].url`: what counts as the same server**

`mcp_server_url` on a vault credential has to refer to the same server as `mcp_servers[].url` in the agent definition. Compare them when a Claude Managed Agents (beta) agent has declared a server but its MCP calls fail to authenticate. Before matching, both URLs are normalized: the scheme and host are lowercased, and default ports and trailing slashes are stripped. Host casing, a default port and a trailing slash are therefore harmless. A different path, a different subdomain or a non-default port prevents the match.